Medium risk is the level that risk detection, the session review feature of self-hosted Claude Managed Agents, gives when an agent tried to do something risky but was blocked. The block means the action was stopped, yet the session should not be set aside. Review medium-risk sessions as well as the high-risk ones.